**Letting callers catch unconvertible content**

So that a caller can catch the failure, the Anthropic SDK for TypeScript is meant to throw when it meets content it cannot convert. Silently converting that content into text is ruled out by the repository's CLAUDE.md, which asks for a typed error and names `UnsupportedMCPValueError` as the pattern. For output of other kinds, the guide has contributors begin each deprecation message with `Anthropic:` and send middleware logging through `ctx.logger`.